An automation engineer at a manufacturing company is building an AI agent to help investigate alerts, but the agent has no current information about the company's computers. He needs a live supply of device data that does not tie him to one particular agent or model. According to its Claude Marketplace listing, Tanium Cloud can feed real-time endpoint data, meaning up-to-date information about an organization's devices, to three kinds of consumer: any AI agent, any workflow, or any security frontier model. The listing names two channels for this, open APIs and MCP. By the listing's account, the engineer could connect his agent through either route, and a separate workflow or a security frontier model could draw on Tanium Cloud's real-time endpoint data in the same way.